The `Content-Type` header on the file part of an upload tells the Claude Files API what kind of file is arriving, for example `application/pdf` or `image/png`. Whether it must be set depends on the beta header. Uploads sent with `anthropic-beta: files-api-2025-04-14` have to include it. Uploads sent without that beta header may leave it out, in which case the API detects the type.